A legal technologist is curious how a drafting assistant could learn a team's house format and also draw on documents the team wrote earlier, without someone pasting them in each time.

Anthropic's legal team does this for privacy impact assessments (PIAs). Anthropic says writing PIAs from scratch was tedious, even when assessments followed similar patterns. The setup has two parts. MCP servers provide the connection, linking Claude to a Google Drive folder of prior PIAs. A Skill is paired with that connection, and it captures the company's format and the issues to look for in each new assessment.

The folder gives Claude past examples, while the Skill supplies the format and standard concerns. Claude drafts a new PIA from that context, and a lawyer reviews and finalizes it.